**Terser tool calls without touching the reasoning switch**

An engineer wants Claude to write shorter explanations and make fewer tool calls, whether or not any reasoning precedes the reply. Turning thinking blocks on or off addresses a different question, namely whether Claude reasons before answering, and that belongs to the `thinking` parameter. The amount of work invested in the response overall is a separate Claude API control that applies with thinking on or off. That control is `effort`.